# Approval gates in customer inquiry intake

An approval gate is a point at which automated work waits for a person to act. The `customer-inquiry-intake` skill, part of the Claude for Manufacturing plugin in `anthropics/claude-plugins-official`, has two of them, and both belong to the estimator. The skill numbers them as gates of Chain 1, its name for the workflow it takes part in.

The first gate concerns contact with the customer. The skill writes its open questions about a request for quote as text that is ready to send, and the estimator is the one who sends it. No mail goes out on anyone's behalf, Microsoft 365 access is read-only by default, and the ERP receives no writes.

The second gate is the estimator's confirmation of the bid/no-bid recommendation. It comes after the questions because a sound call often needs them already in flight, yet it still precedes every costing step. Since the output is a recommendation and not a verdict, the `quote-build` skill proceeds on a `no_bid` if the estimator says to.

One field on the intake form protects this gate. The form always leaves the skill in this state:

```
bid_decision_state: draft
```

Only an estimator moves it to `confirmed` or `declined`, and the form records who did so and when. The skill reasons that a form reaching `quote-build` already marked confirmed by the skill that wrote it "is not a gate at all." The name on an approval is asked for and never taken from the account.

Review also depends on what the person can see. Every document is printed in full in the reply, because one that exists only on disk has been neither seen nor checked. A Word or Excel copy (never `.txt`) may accompany the reply but cannot replace it. Records handed to another skill are saved and summarised, never pasted as raw YAML, and memory blocks are written where the plant's memory lives.